**Q: I live in Excel and Outlook all day. Can I use Claude inside them, the way I delegate work in Claude Cowork?**

Yes, with Claude for Microsoft 365. It extends Claude Cowork to Office documents, and it provides Claude add-ins for working inside four applications: Word, Excel, PowerPoint, and Outlook. There is a Claude add-in for each one, so both of your daily apps are covered. Cowork itself is Claude working directly with your files, folders, and apps to read, edit, and produce real outputs. Choose Claude for Microsoft 365 when the work is in those Office applications, and choose Claude in Chrome when the work is in a browser-based tool.